Priya maintains two Windows front ends for her company's video support tool, an older one and a newer one. Both need a label that changes when a Zoom session's status changes, and she wonders whether she can set the label text straight from the notification.

According to the Zoom plugin's SDK wrappers guide in `anthropics/knowledge-work-plugins`, she must not. A C# handler for the `SessionStatusChanged` event of `ZoomSDKManager`, the C++/CLI wrapper around the native Zoom SDK, must update controls on the UI thread. Both examples carry the comment "Must invoke on UI thread," and each framework has its own call.

WPF uses `Dispatcher.Invoke`:

```csharp
Dispatcher.Invoke(() => {
    StatusLabel.Content = $"{status}: {message}";
});
```

WinForms uses the form's `Invoke` with a `MethodInvoker` delegate:

```csharp
this.Invoke((MethodInvoker)delegate {
    statusLabel.Text = $"{status}: {message}";
});
```

In each case the code sits inside `OnSessionStatusChanged(string status, string message)`.